**`guest_policy` and `enabled` as policy checks**

`guest_policy` and `enabled` are two Claude Tag channel settings that make natural audit checks. Example findings are a guest policy of `allow` and Claude being on in a Slack channel that the organization hasn't approved. What counts as a violation depends on your own policy: the last audit step flags whichever settings and access it forbids. Both values come from reads with inherited values in the Claude Tag API, which is in beta for Claude Enterprise organizations only.